A Plugin's names, owner, creator and timestamps all appear in one response from the Claude Plugins API, as this excerpt of an example shows:

```json
{
  "id": "plugin_01JyHfbRkZvD1gW7oTqXc3Ne",
  "type": "plugin",
  "name": "code-review-helper",
  "display_name": "Code Review Helper",
  "description": "Reviews pull requests against your team's conventions.",
  "manifest_version": "1.2.0",
  "marketplace_id": "marketplace_01HxQ3v9KpZ2mTn8RwLc4Ys7",
  "owner": {"type": "organization"},
  "created_by": {
    "email_address": "user@example.com",
    "type": "user_actor",
    "user_id": "user_01WxYzAbCdEfGhJkMnPqRsTu"
  },
  "created_at": "2026-03-14T09:26:53.589793Z",
  "updated_at": "2026-03-14T09:26:53.589793Z"
}
```

These fields come from the 200 response of Get Plugin, `GET /v1/organizations/plugins/{plugin_id}`, an endpoint limited to Claude Enterprise organizations that have not enabled HIPAA readiness.